An agency account director, Priya, wants Claude Cowork to produce client campaign recaps as her team does. She has a written procedure, a slide master with the agency logo, three recaps she is proud of, and a bit of code that formats charts. She assumes only the written procedure can be handed over.

All four pieces fit into a skill, the reusable folder that teaches Claude a specific kind of work. A Claude Cowork skill can include four kinds of files:

- Instructions, in the SKILL.md file, tell Claude what to do. Her procedure goes here.
- Assets supply raw materials, such as the slide master and logo.
- References show what good looks like, which is the job of her three best recaps.
- Scripts run the repeatable parts the same way every time, like her chart formatter.